For its audit view, a fleet-maintenance tool written in Go stores the kind of each Claude Managed Agents (beta) event in a record of its own and passes it between functions. Those declarations borrowed a type from the SDK, and that type no longer exists after the upgrade to Go SDK v2 (API version `2026-10-21`).

Go SDK v2 removed the enum types of required fields that can hold only one value. Such fields now use a type from the `shared/constant` package, as `TextBlockParam.Type` already did. Any variable, struct field or function parameter declared with a removed type takes the field's new type, for example `constant.AgentMessage` for an agent message event. This call returns its value:

```go
constant.ValueOf[constant.AgentMessage]()
```

Code that only checks a response doesn't need the type at all: `case "agent.message":` inside `switch event.Type` is enough. Optional fields keep their enum types.